**Memo to a new teammate: approvals when the session has async tools**

Before you touch our approval screen, here is what differs when a Claude Managed Agents (beta) session has async tools.

The basic rule is the same everywhere. The session emits an `agent.tool_use`, `agent.mcp_tool_use` or `agent.custom_tool_use` event for a call, and the event's `evaluated_permission` field says what the permission check concluded. When it reads `"ask"`, we owe the session one `user.tool_confirmation` event for that call. When it reads anything else, we send no confirmation, because the API would reject it with a 400 error. A call that the server itself denied under the `auto` policy is in that second group, so our screen has no "override" button for it.

Async tools change the timing in two ways.

First, the agent's other work can continue while a call waits for us. The `session.status_idle` event signals that the session has nothing else to do, and a busy agent might never reach that state. Put the call in front of the reviewer when its tool-use event arrives, and answer with that event's ID.

Second, the queue is not strictly first in, first out. Suppose a GitHub MCP call is waiting and a `bash` call arrives after it. If the reviewer allows the `bash` call, it can start while the MCP call is still unanswered. Do not write interface text suggesting that an older pending call holds back the newer ones.

To get a feel for approvals without writing code, run `ant beta:sessions connect`. It attaches your terminal to a session, displays the call that is waiting, and sends the `user.tool_confirmation` event when you allow or deny it.